**`fallback_credit` in `BetaMessageDeltaUsage` (Claude Platform, beta Messages API)**

`fallback_credit` is a field of the beta Messages API usage object `BetaMessageDeltaUsage`, typed `BetaFallbackCreditUsage` or null. It gives the outcome of the `fallback_credit_token` presented on the request. Every response to a non-batch request that carried such a token includes the field, in either redemption mode; otherwise it is absent. Batch items accept the token but ignore it, and they carry no outcome object.

```
fallback_credit: BetaFallbackCreditUsage or null
```